**My nonprofit's Claude account is run by an admin, and I can't hook up the tool I work in every day. That means the part of Anthropic's staff webinar about connecting tools is no use to me, right?**

No, the webinar plans for that situation. "Claude for Nonprofits: A Staff Guide to Making Claude Useful on Day One" covers three things about connected tools. It shows what changes once the tool your work lives in is connected to Claude, and it shows how to make the connection. For staff who can't connect yet, it covers what to ask an admin to switch on. Anthropic also says attendees leave with a short note for whoever manages their account.